`worker.run()` keeps a Python `EnvironmentWorker` serving a self-hosted Claude Managed Agents environment (beta) indefinitely. The program below authenticates `AsyncAnthropic` with the environment key as `auth_token`, declares a custom tool with `@beta_async_tool`, wraps the run in an asyncio task, and cancels that task on `SIGINT` or `SIGTERM`.

```python
import asyncio
import contextlib
import os
import signal
from anthropic import AsyncAnthropic, beta_async_tool
from anthropic.lib.environments import EnvironmentWorker
from anthropic.lib.tools.agent_toolset import beta_bash_tool


@beta_async_tool
async def get_stock_level(sku: str) -> str:
    """Look up the stock level for a SKU."""
    return f"{sku}: in stock"


async def main() -> None:
    environment_key = os.environ["ANTHROPIC_ENVIRONMENT_KEY"]
    environment_id = os.environ["ANTHROPIC_ENVIRONMENT_ID"]
    async with AsyncAnthropic(auth_token=environment_key) as client:
        worker = EnvironmentWorker(
            client,
            environment_id=environment_id,
            environment_key=environment_key,
            tools=lambda env: [beta_bash_tool(env), get_stock_level],
        )
        task = asyncio.create_task(worker.run())
        loop = asyncio.get_running_loop()
        for signum in (signal.SIGINT, signal.SIGTERM):
            loop.add_signal_handler(signum, task.cancel)
        with contextlib.suppress(asyncio.CancelledError):
            await task


asyncio.run(main())
```